**Q: Something seems inconsistent. Bigger models and higher effort are classed as paid levers, yet our Claude API latency search ran them anyway. Was that a mistake?**

No, that is how a measured latency search, which compares many changes on an eval, is meant to treat them. A larger model or a higher effort level does count as a paid lever, but its cost per task is unknown until it has actually run on your tasks, so there is no figure to judge it by beforehand. The sweep that tests model, effort and thinking together therefore includes it in the quick first pass, a short comparison on a subset of the eval's tasks. The cost measured in that pass is what it is then judged on.